**Questions and answers about Anthropic SDK middleware**

*Where in a Claude API call does middleware run?*
It runs on both sides of the HTTP client: once before the HTTP client sends the request and once after it receives the response. The hook is also called an interceptor.

*Is middleware limited to observing traffic?*
No. A middleware may inspect the outgoing request or replace it, and it may inspect the incoming response or replace it.

*My counter middleware shows more requests than my code made. Is it miscounting?*
It is counting attempts. The SDK's automatic retries travel through every middleware again, so anything that logs or times a request does so once per attempt. One API call that is retried twice produces three passes.

*How does a middleware pass the request onward?*
It calls the next handler, with syntax that depends on the language. Python uses `call_next(request)` and Ruby uses `call_next.call(request)`. TypeScript has `next(request)`, Go has `next(req)`, and PHP has `$next($request)`. Rust calls a method, `next.run(request)`. Two languages pass a second argument: C# with `next(request, cancellationToken)` and Java with `nextClient.execute(request, requestOptions)`.

*Does it matter which cloud serves Claude?*
SDK middleware is stable on the Claude API, Amazon Bedrock (bedrock-runtime included), Claude Platform on AWS, Microsoft Foundry, and Claude Models on Google Cloud in both its Anthropic managed and its Google managed form.